The orchestrator-workers pattern, where an orchestrator LLM plans subtasks and worker LLMs complete them, can be adapted to a new use case through changes recommended in the Claude Cookbook recipe of December 19, 2024. Modify the orchestrator prompt so that it guides task decomposition for the domain. Adjust the worker prompts to supply domain-specific instructions. Add context parameters that are relevant to the application, which reach each worker alongside the original task and its subtask description.